Tool results are the outputs that an application returns to Claude in `tool_result` blocks during tool use on the Claude API. Claude is trained to treat any instructions appearing inside them as potentially untrusted third-party content. A directive placed there may therefore not be followed: Claude can refuse to act on the result, or it can ask the user to confirm the instructions. This applies even when the developer wrote those instructions.